**Q: If I take the marker off last turn's message, doesn't that part of the chat drop out of Claude's cache?**

It stays readable. With explicit breakpoints in the Claude Messages API, where you place `cache_control` on individual content blocks, incremental caching of a chat follows one rule per turn: mark the last block of the last message, and don't mark the earlier turns again.

```python
{"type": "text", "text": "Tell me more about Mars.",
 "cache_control": {"type": "ephemeral"}}
```

Blocks that carried the marker on a previous turn are still read from the prompt cache once the marker has moved on. The read also refreshes their lifetime. The condition is timing: with the default cache lifetime, the next request has to arrive within 5 minutes.